Once a gap between a regulation and a company policy is open, someone has to propose new policy text. Anthropic's Regulatory Counsel plugin offers a marked-up redraft with `[verify]` tags plus a summary of the changes. The underlying policy documents are not edited directly, because the redraft is only a proposal awaiting the policy owner's review. The status report of the plugin's gap-surfacer skill sends users to this step for every open gap through the command `/regulatory-legal:policy-redraft`.